Strict tool use is the Claude API feature that has tool inputs follow your schema. You turn it on by setting `strict: true` on your tool definitions. The inputs in question are the `input` objects in `tool_use` blocks, and the schema is the tool's `input_schema`. It is relevant when invalid calls, such as ones missing required parameters, are a concern.